Spend limits, role-based access, custom data controls, analytics on usage and ROI (return on investment), and Claude Security are the features that Anthropic's Claude Code product page lists on top of the Team plan. An organization gets them with the Claude Enterprise plan, which also keeps everything that Team includes, such as Claude Code for every seat. Anthropic states that usage limits apply and that its prices and plans may change at its discretion.